**Limits of the SDK thread helper**

The thread helper in Claude's SDKs automates create, continue and some replays for message threads (beta), the feature that lets a request carry only new messages. It stops short in five places, which remain the application's work:

- Moving the conversation onto a fallback model.
- Retrying a turn whose stream dropped.
- Sending only the summary after compaction at a token threshold.
- Handling `thread_fingerprint_mismatch` and `thread_unsupported_request` errors.
- Passing messages again when a call failed before any response started.